**Releases that change `system` or `tools` (Claude API, preserved thinking)**

A release that alters your system prompt or tools counts as a change inside conversations that are already running. Even the fix that makes your code append-only, so that it adds updates at the end and leaves sent content alone, can be such a change. On models with preserved thinking, such as Claude Opus 5.5, use the updated `system` and `tools` in new conversations. Each running conversation should keep receiving the values from its last successful request. Its newest thinking was produced after that version, and reverting to an earlier one would invalidate it.